An appeal in Anthropic's directory asks for a plugin refusal or rejection to be reconsidered, and it comes with limits. A member who can edit the plugin may appeal, and each decision can be appealed once. When a deadline applies, the plugin's page in the developer portal (claude.ai/directory/manage) shows it. If that page offers no appeal, the developer should contact Anthropic.